How many tokens did Claude generate in a reply that arrived as a stream? With the Claude TypeScript SDK, a script can print text from Claude Opus 5.6 as it comes in and still answer that question afterwards. Once the `for await` loop over the events has ended, it awaits the assembled message from `stream.finalMessage()`. The figure is then in the field `usage.output_tokens`.

```typescript
const stream = client.messages.stream({
  model: "claude-opus-5-6",
  max_tokens: 64000,
  messages: [{ role: "user", content: "Hello" }],
});

for await (const event of stream) {
  if (event.type === "content_block_delta" && event.delta.type === "text_delta") {
    process.stdout.write(event.delta.text);
  }
}

const finalMessage = await stream.finalMessage();
console.log(finalMessage.usage.output_tokens);
```